**Why a worker abandoned its session after a key change**

A self-hosted Claude Managed Agents worker that presents a revoked environment key receives `401` and drops whatever session it was serving. During a rotation, this happens when revocation comes before every polling process has switched keys. The safe sequence puts revocation at the end: mint the new key, hand it to each process that polls, restart each one, and revoke the old key after its last user is gone. The variable that must hold the new key in every such process is `ANTHROPIC_ENVIRONMENT_KEY`.